# Automatic OAuth for MCP Servers in Claude Code Plugins

A Claude Code plugin can connect to a Model Context Protocol (MCP) server, and many such servers require authentication. The plugin-dev toolkit, in the anthropics/claude-plugins-official repository, treats this subject in its mcp-integration skill. That skill's authentication reference describes four approaches: automatic OAuth, token-based authentication (Bearer tokens, API keys and custom headers), environment variables for stdio servers, and dynamic headers produced by a helper script. It tells authors to pick whichever method best matches their use case and security requirements.

With OAuth, the plugin's server entry carries no credentials. For SSE and HTTP servers, the reference says, Claude Code runs the complete OAuth 2.0 flow on its own. The flow starts when a user attempts to use an MCP tool. Claude Code detects that authentication is needed and opens a browser so that the user can give consent. Once the user has authorized access there, Claude Code stores the tokens securely and refreshes them automatically.

Because Claude Code does this work, the server entry holds no credentials and no auth settings. A type and a URL are sufficient (the URL below is a placeholder):

```json
{
  "service": {
    "type": "sse",
    "url": "https://mcp.example.com/sse"
  }
}
```

The reference names three kinds of known OAuth-enabled MCP servers: GitHub, Google services, and custom OAuth servers. The first two carry the qualifier "when available".